Before a rollout to Ubuntu laptops, a desktop technician named Aiko runs the readiness check, and it reports `virtiofsd` as missing. Her internal mirror doesn't carry it, and she starts drafting a request to get it added, expecting a week's delay.

She can drop the request if she installs the offline package of Claude Desktop on third-party (3P), the `.deb` for Ubuntu 22.04 or later on networks that can't reach `downloads.claude.ai`. With this package, `virtiofsd` is optional. When a device has no `virtiofsd` of its own, Claude's virtual machine uses the copy in the package, and this holds even if the readiness check flagged it as missing before the install.

The exception covers `virtiofsd` only. Tasks still need the QEMU and UEFI firmware packages, which `apt` installs from the devices' usual package mirror.